StockPilot's reorder-policy skill, in Anthropic's `anthropics/cwc-workshops` repository, lists three compliance rules for purchase orders (POs). Any single PO over $10,000 needs a one-line rationale included with it, so that ops can copy it into the ERP. Placing more than five POs in one task requires ending with a one-line total of committed spend. A second PO must not be placed for a SKU that already has an open PO covering the need.